**Q: US Gov tenant, Claude Office add-in. Which endpoints change for consent and token validation?**

A: They move to the `login.microsoftonline.us` host. The claude-for-msft-365-install plugin gives these three addresses for the admin consent URL, the token's `iss` (issuer) claim and the JWKS (signing keys), in that order:

```
https://login.microsoftonline.us/<tenant-id>/adminconsent?client_id=<app-id>
https://login.microsoftonline.us/<tenant-id>/v2.0
https://login.microsoftonline.us/<tenant-id>/discovery/v2.0/keys
```

Check your backend's settings, because a validator pinned to the `.com` host rejects every request. The same warning applies to any AWS OIDC (OpenID Connect) identity provider in the chain.